# Pre-Launch Questions for a Go Tool-Using Service on the Claude API

Use these questions to check a service that offers tools to Claude through the Anthropic Go SDK.

**Does your API key require a workspace header?** It does if it is a personal or service account key scoped to the organization. Such requests name the workspace by its ID in the `anthropic-workspace-id` header, and the Go SDK has an option to select the workspace on each request.

**Where does the tool's input schema come from?** One route is reflection over a Go struct tagged with `json` and `jsonschema_description`, using `github.com/invopop/jsonschema`:

```go
type GetCoordinatesInput struct {
	Location string `json:"location" jsonschema_description:"The location to look up."`
}

reflector := jsonschema.Reflector{AllowAdditionalProperties: false, DoNotReference: true}
schema := reflector.Reflect(GetCoordinatesInput{})
inputSchema := anthropic.ToolInputSchemaParam{
	Properties: schema.Properties,
	Required:   schema.Required,
}
```

**Are the definitions in the type that `Tools` expects?** Tools are written as `anthropic.ToolParam` values, but `anthropic.MessageNewParams` wants `[]anthropic.ToolUnionParam` in `Tools`. Convert them with `OfTool`:

```go
toolParams := []anthropic.ToolParam{{
	Name:        "get_coordinates",
	Description: anthropic.String("Accepts a place as an address, then returns the latitude and longitude coordinates."),
	InputSchema: inputSchema,
}}
tools := make([]anthropic.ToolUnionParam, len(toolParams))
for i, toolParam := range toolParams {
	tools[i] = anthropic.ToolUnionParam{OfTool: &toolParam}
}
```

**Is the history updated in the right order?** After `client.Messages.New` returns, append `message.ToParam()` first. Then gather one result per `anthropic.ToolUseBlock` into a `[]anthropic.ContentBlockParamUnion` called, for example, `toolResults`.

**When does the loop stop?** It ends on a pass that produced no tool results. On any other pass, add the results as one turn and call the API again with `Tools` set:

```go
if len(toolResults) == 0 {
	break
}
messages = append(messages, anthropic.NewUserMessage(toolResults...))
```